**Building a dashboard that counts our Claude Tag Bundles, channels and workspaces from the API. Which counts will come up short?**

All three can. The Claude Tag API, a beta for Claude Enterprise organizations only, drops one group from each list:

- **Bundles** (named sets of access such as connectors and repositories): those that Claude Tag manages are omitted, such as one that it creates for a channel.
- **Slack channels:** only channels that are set up appear. The others store no settings and follow their workspace.
- **Enterprise Grid workspaces:** any that aren't set up are absent, and claude.ai is where you check for them.

Reading every page of each list is still necessary, but it won't bring these objects back. Label the dashboard figures as what the API lists, not as organization totals.